**No confirmation after asking Claude to wait for mentions**

You told Claude in a Slack channel to answer only when someone @-mentions it, and no confirmation came back. The same change can be made by hand. Every Claude reply in the channel has a footer with a **Configure** link, which leads to the Claude Tag Configure page; there, switch off **Respond automatically** and click **Save**. The exception is a channel whose settings an admin has locked, which the page tells you. In that case an admin has to be the one to turn automatic replies off.